`HTTP 401 Unauthorized` from the tunnel client leaves a cleanup job when the stored credential wasn't a connect token. Say a setup token, or some other kind of key, was put where your Claude Enterprise MCP tunnel expects its connect token. Replacing it doesn't invalidate that key: it stays valid. Revoke it, but first check whether anything else uses it, because revoking cuts off every other use.